**Reading the vocabulary in Claude tracing partner descriptions**

The Claude API and the Anthropic SDK can record Messages API requests, tool uses and Managed Agents sessions as OpenTelemetry traces. A trace is the complete record of one request through a system, and a span is one step inside it, such as a model request or a tool use. Anthropic names partner platforms that receive these traces and gives each a one-line description. Three terms in those lines help tell similar partners apart.

*Control plane.* Two partners use this phrase. Databricks is a unified AI control plane for observability and evaluation. Snowflake is an agentic control plane, and its description says that observability and governance are built in. A reader looking for the word "governance" will find it only in Snowflake's line.

*Evaluate.* Building evals from real traffic is one use of Claude traces, and several partners mention evaluation. Arize AI is a unified observability and evaluation platform for AI, wording close to that of Databricks but with "platform" in place of "control plane". Amazon CloudWatch Omni lists four verbs for agents: build, observe, evaluate and optimize. Splunk lists three: observe, evaluate and secure. The two share "observe" and "evaluate", then diverge.

*Agent.* Some partners define themselves by agents. LangSmith is an agent engineering platform, while Braintrust is an active observability platform for agents.

All seven platforms above are partner destinations for Claude traces. The Claude API and the SDK label spans with attributes from the GenAI semantic conventions, so a platform that supports those conventions recognizes the spans with no extra setup.